**Why full-disk encryption matters for local research data**

Operating-system permissions are what protect conversation history, project files, and saved memory on a researcher's computer; encryption there covers just two things, sign-in tokens and members' stored credentials for compute and cloud storage. For that reason, organizations should extend their full-disk encryption and device management policies to this data, which is the local folder kept by the Claude Science desktop app (the standalone app, now closed).